**Retrying commands that auto mode denied in Claude Code**

When auto mode denies a command, Claude Code 2.1.89 offers two ways to try again. A user gets a notification and can find the command under the Recent tab of `/permissions`, then retry it with the `r` key. A hook author can respond to classifier denials programmatically, returning `{retry: true}` so the model knows another attempt is allowed. The hook that fires after these denials is `PermissionDenied`.